`otel.SetTracerProvider` comes with a timing rule when it is used to trace the Anthropic Go SDK. The function registers an OpenTelemetry tracer provider, which is the object responsible for creating spans. That registration has to be complete before the first SDK call that should be traced, so the line belongs above that call in the program's execution order.

```go
otel.SetTracerProvider(provider) // first

client := anthropic.NewClient()
message, err := client.Messages.New(ctx, params) // then the call to trace
```